A home-grown logger for a dental-office scheduling bot joins each conversation into one long string. In the results page, the whole exchange between patient and bot appears as an unbroken block.

That block points to a trace-format problem. A trace is the saved conversation for an eval case, and the `/claude-api hillclimb` report expects each trace file to be a JSON list of `{role, content}` turns:

```json
[
  {"role": "user", "content": "Can I move my cleaning to Friday?"},
  {"role": "assistant", "content": "Which time on Friday suits you?"}
]
```

In the full viewer, `build-report.mjs`, a well-formed transcript renders as distinct turn cards. With the lite builder, which links to trace files, the equivalent check is opening one and confirming it has this shape. One transcript should be spot-checked every round.